**The `Origin` and `Host` check in a Claude Code channel**

The `Origin` and `Host` check at the top of the `fetch` handler in `webhook.ts`, a TypeScript sample Claude Code channel (an MCP server that pushes events into a session), protects the local HTTP port from web pages on the same machine. A request gets 403 if it has an `Origin` header, which browsers attach to a POST or cross-site read, or if `Host` isn't `localhost` or `127.0.0.1`, the sign of DNS rebinding. Channels are in research preview; Team and Enterprise organizations must enable them.

```ts
const local = /^(localhost|127\.0\.0\.1)(:\d+)?$/i.test(req.headers.get('host') ?? '')
if (!local || req.headers.has('origin')) return new Response('forbidden', { status: 403 })
```